Fresh material comes first: a single subject every ~3-5 days, studied through outlining, reading, flashcards and a handful of MBE or essay questions. Heavier practice comes next, with more MBE questions, more essays, simulated conditions and every subject in rotation. The final stretch goes to full practice exams, a light pass over strong areas and the weakest subtopics found in the `session_history` log of finished sessions. Those stages are the learning, drilling and review phases of normal mode in the claude-for-legal study-plan skill, published by Anthropic for law students.